**Q: Does Claude Code's WebFetch tool check the domain against the blocklist on every single request, or is the result cached?**

It depends on the result. The WebFetch domain safety check sends a hostname to `api.anthropic.com` to compare it with Anthropic's safety blocklist. When a hostname passes, Claude Code caches it for five minutes, so several fetches from the same host within that window reuse the earlier result.

A hostname that was blocked, or whose check failed, gets no such treatment: Claude Code checks it again on the next request. If a check failed because `api.anthropic.com` was unreachable, for instance, the next fetch for that host runs the check again.